Property ordering in Claude structured outputs depends on the kind of property. In JSON outputs, required properties follow the order of the schema's `properties`. Optional properties, with most schemas, may land in any position. For strict tool inputs, meaning the inputs of tools marked `strict: true`, any order is possible. Code should therefore look values up by key rather than by position.